**Reporting an unexpected failure in MCP**

If the receiver of a Model Context Protocol (MCP) request hits an unexpected condition and cannot fulfill the request as a result, protocol version 2026-07-28 has it respond with JSON-RPC error code `-32603`. A simple example is `{"code": -32603, "message": "Internal error"}`. The code signals that the error occurred on the receiving side. In the schema, this error is named `InternalError`.